Adspirer Search Ads, a Claude plugin by Adspirer, offers several research and diagnostic functions, according to its marketplace listing. It can research Google keywords with live CPC (cost per click) and search volume figures. It can review search terms and add negative keywords. The listing also says that the plugin can find wasted spend and check two account metrics, impression share and Quality Score.